# Design note: a per-thread usage table for Managed Agents sessions on Amazon Bedrock

**Goal.** Show one row per thread for a chosen session, with time, token, tool and cost columns.

**Data feed.** The beta Claude Managed Agents API on Amazon Bedrock offers `GET /anthropic/v1/sessions/{session_id}/threads`. Each call covers the threads of a single session, named by the string path parameter `session_id`. A view that spans several sessions therefore makes separate calls for each session ID.

**Time columns.** Going by the shape of Anthropic's sample response, each thread has a `stats` object, and we map `stats.active_seconds`, `stats.duration_seconds` and `stats.startup_seconds` to three columns. The `usage` object has its own `active_seconds`, so internal column keys keep the full path to avoid a name collision.

**Token columns.** We read `usage.input_tokens`, `usage.output_tokens` and `usage.cache_read_input_tokens` directly. Cache creation is reported as two numbers inside `usage.cache_creation`, namely `ephemeral_5m_input_tokens` and `ephemeral_1h_input_tokens`, and the table keeps them separate.

**Tool columns.** `usage.server_tool_use` supplies `web_search_requests` and `web_fetch_requests`. The sample thread shows 3 searches and 0 fetches.

**Cost column.** `usage.list_cost` looks like this in the sample:

```json
{
  "amount": "2500",
  "currency": "USD"
}
```

Because `amount` arrives as a string while the token counts arrive as numbers, the parser must type them differently. We store `currency` next to every amount.

**Row order.** The API returns the primary thread first and then the children in spawn order, and the table uses that sequence as its default sort.